Per-message effort in the Claude API sets an effort level at a point within a conversation. When the API rejects such a change with a 400 error because thinking is off, through either `"disabled"` or `"between_tools"`, two repairs are available. Remove the change, so that effort stays at the current level. Or use adaptive thinking, by leaving out `thinking` or sending `{"type": "adaptive"}`.